EVENT_SUBSCRIPTION is `msg_type` 5 in the Zoom Plugin's RTMS sample code, sent on the signaling socket with `event_type` 8 for `PARTICIPANT_VIDEO_ON` and 9 for `PARTICIPANT_VIDEO_OFF`. `VIDEO_SUBSCRIPTION_REQ` appears there as `msg_type` 28. The plugin warns that the March 2026 changelog did not publish numeric values for the new message types, so the protocol definitions should be checked before hard-coding them.

```javascript
signalingWs.send(JSON.stringify({
  msg_type: 5, // EVENT_SUBSCRIPTION
  events: [
    { event_type: 8, subscribe: true }, // PARTICIPANT_VIDEO_ON
    { event_type: 9, subscribe: true }  // PARTICIPANT_VIDEO_OFF
  ]
}));

signalingWs.send(JSON.stringify({
  msg_type: 28, // VIDEO_SUBSCRIPTION_REQ
  user_id: selectedUserId,
  subscribe: true,
  timestamp: Date.now()
}));
```